**Q: Which settings does the Zoom Meeting SDK's initialization struct expose on Linux? I'm mostly after logging and crash dumps.**

Those settings are in the InitParam structure, declared as `tagInitParam`. Three of its fields concern you: `enableGenerateDump` enables crash dumps, `enableLogByDefault` enables logging, and `uiLogFileSize` sets the log file size in MB, with a default of 5. The Zoom plugin's Meeting SDK Linux reference (anthropics/knowledge-work-plugins) lists ten fields in all:

```cpp
struct tagInitParam {
    const zchar_t* strWebDomain;        // "https://zoom.us"
    const zchar_t* strBrandingName;     // Custom branding name
    const zchar_t* strSupportUrl;       // Support URL
    SDK_LANGUAGE_ID emLanguageID;       // LANGUAGE_English, etc.
    bool enableGenerateDump;            // Enable crash dump
    bool enableLogByDefault;            // Enable logging
    unsigned int uiLogFileSize;         // Log file size (MB, default: 5)
    RawDataOptions rawdataOpts;         // Raw data options
    ConfigurableOptions obConfigOpts;   // Config options
    int wrapperType;                    // SDK wrapper type
};
```